`ant apply`, a command of the `ant` CLI, reads two definition files in the Slack × Claude Managed Agents quickstart (anthropics/claude-quickstarts):

```
agents/slack-assistant.md
environments/slack-assistant.yaml
```

The Markdown file defines the agent. Its frontmatter is the agent's configuration, and its prose is the system prompt. The YAML file defines the environment for that agent.